**How does a chat assistant produce an actual spreadsheet? What's going on behind the scenes in Claude?**

Claude has a private, sandboxed computing environment directly in claude.ai. When you ask for a file, it writes and runs code there, for example Python or JavaScript, and uses common code packages to create documents, spreadsheets and slides. This is the code execution and file creation feature. The environment isn't limited to office files. You can also have Claude use it for data analysis, for debugging code snippets, and for lighter tasks such as creating GIFs. Creating files draws on your plan's usage limits and uses more of them than a normal chat does.